**My Claude Code status line script is slowish. When another update comes in mid-run, I assume it waits for my script to finish first?**

It doesn't wait. If a new update triggers while your status line script is still running, Claude Code cancels the in-flight script. The status line is the bar at the bottom of Claude Code that shows your script's printed output, and an update trigger is an event that re-runs the script, such as a new assistant message, a finished `/compact`, or a permission mode change.

For a slow script, this means a run can be cut short whenever one of those events arrives before it completes, so don't write it on the assumption that every run reaches its last line.